Rotating the long-lived secret stored in CI has become a quarterly chore at a crossword-puzzle publisher, whose GitHub Actions jobs call Claude to check clues. The build engineer wants Claude Platform to trust the tokens that GitHub hands to each job instead.

Workload identity federation (WIF) does this, and it needs an issuer: a record of who produces the tokens. The Admin API registers GitHub Actions as one, shown here in the Python SDK (releases from August 26, 2026 on):

```python
issuer = client.beta.organization.federation.issuers.create(
    name="github-actions",
    issuer_url="https://token.actions.githubusercontent.com",
    jwks={"type": "discovery"},
)
```

Federation issuer endpoints reject API keys, admin keys included. The call needs an `org:admin` OAuth token in `ANTHROPIC_AUTH_TOKEN`, and `ANTHROPIC_API_KEY` should be unset because the SDK prefers the key when both exist. The engineer keeps `issuer.id` for the federation rule that maps GitHub's tokens to a service account.